**Q: Does the order of content inside a prompt matter for Claude API prompt caching, or is marking a breakpoint enough? Ours opens with the customer's name and account tier, followed by a long product manual.**

Order matters. The breakpoint marks the end of the prompt content you want cached, and anything dynamic above it reads cold, meaning it is processed without help from the cache. A customer's name and tier change between requests, so in your layout they work against you. When the aim is a shorter wait on a long prompt that is read again on every call, static content goes first: manual, then breakpoint, then the per-customer details. Time the old and new layouts in the same run, and check quality on your eval before calling the reorder a win.